A graduate student has put off system updates on his MacBook until his thesis is done. When he installs Claude Code, it aborts with `dyld: cannot load` followed by `Abort trap: 6`. A labmate suggests getting it through Homebrew so he can avoid touching the operating system.

Homebrew won't solve this. Alternative install methods like Homebrew download the same Claude Code binary, so the `dyld` error comes back. Claude Code requires macOS 13.0 or later, and the student should start by seeing where he stands: open the Apple menu, select About This Mac, and read the version number. If it is older than 13.0, the fix is to update macOS. The same advice covers a `dyld: Symbol not found` error that references `libicucore`, which also means the macOS version is older than the binary supports.